**Three outcomes of editing history ahead of a thinking block**

A 400, a drop with the reason `prefix_binding_mismatch`, or a `thinking_mismatch_allowed` entry: these are the ways the Claude API answers when a client edits the conversation that precedes a replayed `thinking` block on Claude Fable 5.1, Claude Opus 5.5 or Claude Sonnet 5.5. The 400 comes with `prefix_mismatch_behavior` set to `"error"`, the drop with `"drop_block"`, and the entry when the field is left unset. All three models apply one and the same test here, the prefix check of preserved thinking.